A backend developer spends most of her day in Claude Code, and her team keeps its monitoring data in Datadog. She wants the two connected so that she can reach that data from the place where she already writes code, and she would rather not configure the connection by hand.

The Datadog plugin, listed in the Claude plugin marketplace on claude.com, is meant for this. It lets users use Datadog directly in Claude Code. The link runs through a Datadog MCP server, which is the component that connects Claude Code to Datadog, and the plugin supplies that server preconfigured.

She should keep one condition in mind before she tells her teammates about it: the Datadog plugin is in preview. Its listing is at https://claude.com/marketplace/plugins/datadog, which also offers a link to view the plugin's source.